**`claude mcp add --web <name> <url>`**

In Claude Code, `claude mcp add --web <name> <url>` adds a remote Model Context Protocol (MCP) server to the user's claude.ai account as a connector. The terminal only begins the process: the command sends the user to claude.ai to finish adding the server.

```
claude mcp add --web notion https://mcp.notion.com/mcp
```

Claude Code v2.1.330 or later is required. Team and Enterprise plans need v2.1.332 or later.